Every data-import script that Claude writes for a veterinary-records product is checked against sample files automatically. The team runs all of them at one high setting, although most scripts are simple.

Because the outcome is checkable, a two-pass policy on the effort parameter is cheaper than a fixed setting. Effort governs how much thinking, tool calling and self-verification Claude does. Run every script at a low level such as `low`, run the check, and send only the failures through again at a higher level such as `high`.

Two conditions apply. The policy needs a failure signal, and a checker that passes bad work lets those failures through, so the sample-file check must be strict. Each first-pass failure also takes two runs' worth of wall-clock time, which means the saving is paid for in latency on those scripts.